**Q: I assume every result from `/ai-governance-legal:use-case-triage` ends with both the privacy note and the product counsel note, just to be safe?**

No, the skill says the opposite. The use-case-triage skill in the ai-governance-legal plugin (Anthropic's claude-for-legal repository) has two cross-plugin handoffs, which are referrals to workflows in other plugins. The privacy handoff applies when a use case involves personal data, and the product counsel handoff applies when it is a new product feature involving AI. Its instruction to Claude reads: "Only flag handoffs that are actually relevant. Don't append both as boilerplate to every triage." A triage carries a handoff note only when that handoff's condition is met.